**Comparing the Portfolio, Estate and Tax Uses of the Financial Advisors Plugin**

The Financial Advisors plugin on the Claude marketplace lists six uses: Pre-Meeting Prep, Post-Meeting Follow-Up, Portfolio Rebalance Review, Estate Brief, Tax Brief, and Compliance Check. Three of them, Portfolio Rebalance Review and the two briefs, can be compared through the example prompts that the listing gives.

| Use | Example prompt | Scope | Timing |
|---|---|---|---|
| Portfolio Rebalance Review | "Show me which households have drifted from their target allocation this quarter" | Several households | This quarter |
| Estate Brief | "Summarize the Johnson family's estate documents before their annual review" | One family | Before an annual review |
| Tax Brief | "Put together a year-end tax brief for the Martin household" | One household | Year-end |

Scope is the clearest difference among the examples. The rebalance prompt names no client. It asks the plugin to identify the households whose holdings have moved away from their target allocation, meaning their intended mix of investments. Both brief prompts use a sample client name and concern only that family or household.

The requested result also differs. The portfolio example asks which households have drifted, the estate example asks for a summary of existing estate documents, and the tax example asks for a brief to be put together.

For the plugin as a whole, the listing names the advisor's custodian, CRM (customer relationship management system) and planning platforms as the places its data comes from. That data supports portfolio review and the estate and tax briefs, and also meeting preparation, follow-up drafts and compliance checks.